A technical writer is scripting an agent that checks a folder of manuals for outdated terms. It needs to open and search files, and it also calls a glossary tool that she wrote herself. She wants every other built-in tool out of Claude's view, but she worries that trimming the list will also remove her glossary tool.

The `tools` option of the Claude Agent SDK handles this. With `tools: ["Read", "Grep"]`, only the listed built-ins are in Claude's context, and unlisted built-ins are removed. MCP tools, including custom tools registered through `mcpServers`, are unaffected, so the glossary stays available.

```typescript
options: {
  tools: ["Read", "Grep"],
  mcpServers: { glossary: glossaryServer },
  allowedTools: ["mcp__glossary__lookup_term"]
}
```

In this TypeScript example, `glossaryServer` is the server she created with `createSdkMcpServer()`. The `tools` option sets availability only, meaning what Claude can see. Pre-approving calls is the separate job of `allowedTools`.